**Relay and event server checks in `cwc-fix`**

The health check in Agent Battle's `cwc-fix` command (anthropics/cwc-workshops) tests relay registration by sourcing `.env.setup` and requesting the relay's status path. If `RELAY_URL` is unset or the request fails, it prints "(no .env.setup — run ./setup.sh first)". The event server is tested through its leaderboard endpoint, with `http://localhost:8888/api` used when `LEADERBOARD_URL` is unset or empty.

```bash
. .env.setup 2>/dev/null
[ -n "${RELAY_URL:-}" ] && curl -fsS -m 5 "${RELAY_URL%/}/p/${RELAY_KEY}/status" 2>&1 || echo "(no .env.setup — run ./setup.sh first)"
curl -fsS -m 5 "${LEADERBOARD_URL:-http://localhost:8888/api}/leaderboard" 2>&1 | head -c 200 || echo "(unreachable)"
```